# Decision guide: what to do when something comes up while contributing to the Claude Cookbooks

Anyone working in the anthropics/claude-cookbooks GitHub repository can use the rules in its CONTRIBUTING.md to settle several common situations.

**You have found a security issue.** Report it privately to security@anthropic.com. The guide treats security reports separately from ordinary requests for help, and this address is the one it names for them.

**You need help with a contribution.** Two channels are listed. One is GitHub Issues, at github.com/anthropics/claude-cookbooks/issues. The other is the Anthropic Discord, at anthropic.com/discord.

**Your notebook needs an API key or another sensitive value.** Supply it through an environment variable. The rule on committing is absolute: API keys and secrets never go into a commit. During setup, the guide has contributors copy the example file and add their Claude API key to the copy:

```bash
cp .env.example .env
# Edit .env and add your Claude API key
```

**Your branch has grown to hold two unrelated changes.** Split them. Pull requests in this repository are meant to stay focused, with a single feature or a single fix in each. A contributor who added a text-to-SQL notebook and also repaired a bug elsewhere would open one pull request for the notebook and another for the repair.

**A reviewer has commented on your pull request.** Respond to the feedback. The guide asks contributors to address review comments promptly.